Code that stops threads in a Claude Managed Agents (beta) session should expect an error for one kind of target and no effect for another. An idle child thread whose stop reason is `budget_reached` or `end_turn` is left exactly as it was. A thread that has terminated is different: naming it yields a 400 error. Both outcomes belong to `user.interrupt`, the event that stops the thread identified by `session_thread_id`.